When an `ant` CLI profile is reused, the base URL from its very first login stays in place. That matters for a developer preparing a profile called `admin` to get an `org:admin` OAuth token for the Anthropic Admin API: if `admin` existed earlier, it may still hold an old address. Writing the URL into the profile explicitly covers this case, and the command for it is `ant profile set`.

```bash
ant profile set base_url https://api.anthropic.com --profile admin
```